**We use Docusign across the company. What's it doing with Claude, and is it only for lawyers?**

It isn't limited to lawyers. Docusign said that, with Anthropic, it is bringing the Docusign platform directly into Claude, so that both legal and cross-functional stakeholders can create, review and move agreements forward using natural language. The company explained its reasoning in a statement on Anthropic's Claude for legal teams page: "Legal sits at the center of every agreement, but too often the work is disconnected from the rest of the business."